About 100 days is the age beyond which a position's as-of date gets flagged as stale in an alternative-investments brief. An unchanged figure could otherwise be read as a sign that nothing happened, when in fact it is simply old; private-fund NAVs (net asset values) usually trail by a full quarter. The threshold and the explanation both come from alts-brief, the skill in Anthropic's Claude for Financial Advisors plugin that prepares advisors for alts reviews.